**Path parameters `rbac_group_id` and `user_id`**

`rbac_group_id` and `user_id` are the two path parameters of the Claude API's beta Remove RBAC Group Member endpoint, and both are strings. `rbac_group_id` holds the ID of the RBAC Group, and `user_id` holds the ID of the User to remove from it.

```
DELETE /v1/organizations/rbac_groups/{rbac_group_id}/members/{user_id}
```

The endpoint is for Claude Enterprise organizations only. If the group was provisioned by an identity provider (source type `"scim"`), the API cannot modify its membership.